**Batch job, 20 worker threads, Anthropic Java SDK. One client per worker, or one for all?**

One for all. An application should create no more than one client. Every client carries a connection pool and thread pools of its own, and those are more efficient when requests share them, so 20 clients would mean 20 separate sets of pools. Build the client once at startup and hand that instance to each worker:

```java
AnthropicClient client = AnthropicOkHttpClient.fromEnv();
```

If a particular worker needs different settings, such as another base URL or retry count, call `withOptions()` on the shared client. It gives you a modified configuration on top of the same connection and thread pools and leaves the original client unchanged.